**Q: A long report from Claude stopped partway. Is regenerating from the top my only choice?**

No. The Messages API has a feature for this case called Resumable Messages. It continues a long response from the point where it stopped, and it does so with a resumption token.

The name is easy to mix up with message threads, another Messages API feature. Message threads send only the new messages on each request to give long-running agents a faster time to first token. When the problem is an unfinished long response, such as your report, Resumable Messages and its resumption token are what to look for.